After a power cut at a boat-rental company's office, the booking site came back fine, but every agent definition and past conversation on the in-house agent server had vanished. The developer had started the server quickly for a demo and set up nothing else.

That outcome is what self-hosted Claude Managed Agents does when no database is present. The server, `cma-server`, then keeps its data in memory, and a restart erases it. The data in question includes agents, sessions, and each session's history.

The fix is to give the server a database, and the required one is PostgreSQL 16 or later. The PostgreSQL 14 instance behind the booking site falls short of that version, so the developer needs a newer one. Running and securing that database is the company's job, along with the server and sandboxes.